**Q: A machine has downtime logged but no production records. That counts as a contradiction and gets escalated, I assume?**

It does not. In the data-consolidate skill of Anthropic's Claude for Manufacturing plugin, only evidence of the missing activity itself contradicts a Class 6 genuine one-sided record, and downtime or maintenance on a machine with no production is not such evidence. A real contradiction is a closed production work order with no output in the MES (manufacturing execution system) that is cited on an NCR (nonconformance report), on inspection rows or by a lot, since it was plainly run. That record keeps class 6 and carries `contradicted_by`, naming the source and record, as in `quality_ncrs.csv NCR-2026-0141`. Consumers of the data route it as an exception, "one-sided, contradicted by NCR-2026-0141", never to "Checked, nothing wrong".